Priya, an operations manager, has already studied how to collaborate well with an AI assistant, yet she still can't say why a tool handles one request smoothly and fumbles the next. She wants to understand the other side of the partnership, meaning what the machine itself brings to the work.

The Claude Academy course AI Capabilities and Limitations fits that gap. The AI Fluency Framework, also called the 4D Framework, teaches a person how to collaborate with AI. AI Capabilities and Limitations turns the question around and teaches how AI is able to work with the person. Priya can begin with its 4-minute introductory lesson, Intro to AI Capabilities and Limitations, which offers a mental model of the machine.